**Who signs workload tokens when Claude Managed Agents is self-hosted?**

*We use workload authorization grants on the hosted service, and Anthropic signs them. I expect Anthropic keeps signing them when we run the server ourselves, correct?*

No, that role moves to you. Workload authorization grants signed by Anthropic aren't available on a self-hosted Claude Managed Agents server. The reason is that your server is its own token issuer, meaning that it is the party that signs the tokens.

The replacement is to have your server sign a token for each agent. If your application depends on Anthropic-signed grants today, include the switch to server-signed, per-agent tokens in your migration work.